What can a product show on screen while Claude Opus 5.6 or Claude Sonnet 5.6 is still reasoning? A summary is unavailable at that point, because on these models the Claude API sends a `thinking` block's summary only once the block's reasoning is over. To let users see the task that Claude has in hand, the request should ask for thinking titles instead of summaries. That means changing `display` from `"summarized"` to `"titles"`, after which every `thinking_delta` event containing text holds a single thinking title.